An empty repository, a Dockerfile and a brief to build a Claude-powered menu translator for a hotel group: that is what a contractor has on Monday morning. The first line he needs is the one that pulls in the PHP dependencies.

For Claude Managed Agents, where an agent is a saved model, prompt and tool configuration that sessions run against, the PHP setup takes two Composer packages. One is Anthropic's SDK, `anthropic-ai/sdk`, and the other is `guzzlehttp/guzzle`. A single command installs both:

```bash
composer require "anthropic-ai/sdk" "guzzlehttp/guzzle"
```

The SDK version deserves a check afterwards. Anthropic's PHP examples for Managed Agents need SDK 1.0.0 or newer, because earlier versions require a `type:` argument on most `::with()` calls and those examples leave it out. With both packages in place, the translator's code begins with `use Anthropic\Client;` and `$client = new Client();`.